Displaying web fetch citations follows one of two rules, depending on how an application handles the Claude API's output. Citations here are references to the original documents that the web fetch tool retrieved. Where the output goes straight to end users, the application should include citations to the original source. Where the application modifies the output beforehand, which includes reprocessing it or combining it with its own material, the appropriate way to display citations is settled in consultation with its legal team.